Dispatchers at a snowplow depot ask Claude which streets to clear first, and the depot's console should print the reasoning under its own heading. The developer needs to pick out just that material from a stream read with the Anthropic Python SDK.

Reasoning comes in a thinking block. It opens with a `content_block_start` event whose `event.content_block.type` is `"thinking"`. The words follow in `content_block_delta` events where `event.delta.type` is `"thinking_delta"`, and they sit in `event.delta.thinking`.

```python
with client.messages.stream(
    model="claude-opus-5-6",
    max_tokens=64000,
    thinking={"type": "adaptive", "display": "summarized"},
    messages=[{"role": "user", "content": "Rank these streets for plowing"}]
) as stream:
    for event in stream:
        if event.type == "content_block_start":
            if event.content_block.type == "thinking":
                print("\nReasoning:")
        elif event.type == "content_block_delta":
            if event.delta.type == "thinking_delta":
                print(event.delta.thinking, end="", flush=True)
```

On Claude Opus 5.6, thinking text is empty without `"display": "summarized"`, and each summary arrives only when its thinking block finishes.